# Forum answer: does Claude know how much context it has left?

**Question.** My research agent saves notes to files and resets its context window when the window fills up. Does Claude track its remaining space, and do I need to prompt for anything?

**Answer.** That depends on the model. The ability is called context awareness, and just two models have it: Claude Haiku 4.5 and Claude Sonnet 4.5. They follow their remaining window, or "token budget," throughout a conversation and plan tasks around what is left. Check availability before choosing Claude Sonnet 4.5, because it is retired on Anthropic-operated platforms. Partner-operated platforms decide their retirement dates separately. If you use one of these models, the memory tool is a good companion for handling the move between windows.

Working across windows is a separate strength. Claude's latest models track state well in long-horizon reasoning. They make steady advances on a few items at a time instead of tackling the whole job together, and the benefit shows most over several context windows or task iterations: Claude works on the task, saves the state, and resumes in a fresh window.

As for prompting, consider telling Claude what your harness does. This applies to any harness that compacts context or lets Claude save it to external files, as Claude Code does. Left uninformed, Claude might sometimes start winding down near the limit. Anthropic's sample prompt for a compacting harness makes three points that you can adapt:

1. The context window will be compacted automatically, so token budget concerns are no reason to stop.
2. Progress and state should be saved to memory before the window refreshes.
3. The task should be completed fully. The sample's final sentence is:

```text
Never artificially stop any task early regardless of the context remaining.
```